# Worked example: an Owner blocks a connector's interactive tools for a whole organization

Priya is an Owner of her company's Claude Team plan. The company uses a task tracker's interactive connector, which is a connector that displays the service's own app inside Claude conversations. She wants nobody in the organization to have that app open in their chats. On Team and Enterprise plans, an Owner can block a tool for everyone, so she can make the change herself.

**Collecting the tool names.** Priya does not start in the admin pages. She opens her own connectors list at https://claude.ai/customize/connectors/yours, selects the task tracker's connector, and looks under **Interactive tools**. She writes down the tools listed there, because these are the ones to block.

**Opening the organization's settings.** Next she goes to **Organization settings > Connectors** at https://claude.ai/admin-settings/connectors and selects the same connector.

**Finding the permissions.** The area that she needs is named either **Tool permission restrictions** or **Tool permissions**. Her page shows tabs, so she checks under **Tools** or **Configuration**. The tools appear in a list. Had the list been empty, she would have needed to connect the connector with her own account first.

**Applying the restriction.** Priya selects **Blocked** for each interactive tool on her list, one by one.

**The result.** The restriction now covers everyone in the organization who uses the task tracker's connector. A colleague who liked the project board asks whether he can switch it back on for himself. He cannot, because individual users can't override a restriction that an Owner has set for the organization.